A usage-logging diff, meaning a code change that records `response.usage` for every Claude API request, belongs among the free wins of a cost optimization, the changes that do not lower output quality. It is proposed when the application has no such logging yet. The analysis does not wait for the change to ship or for logs to accumulate. It notes the diff and carries on with the estimate drawn from the request-building code.